**First time calling Get Bundle Repositories. What comes back?**

*Do I need one call for write access and another for read-only? And do I loop for more results?*

One call is enough. Get Bundle Repositories, part of the Claude Tag API (beta, available to Claude Enterprise organizations only), returns both of a Bundle's lists together with no pagination. The write access list is in `repositories` and the read-only list is in `read_only_repositories`. Each is sorted by Unicode code point, ignoring case. The entries carry the names that GitHub has at the moment of the request, so two reads can differ if a repository or a GitHub organization was renamed in between.